One analyst on a deal team works with Claude inside an open Excel workbook, while a colleague needs a valuation file generated with no spreadsheet session running. Both want to know how the formulas should be written.

The dcf-model skill in Anthropic's financial-services repository gives different instructions for each. Inside Excel, in the Office Add-in environment, it tells Claude to use Office JS directly and not Python/openpyxl. Derived cells get `.formulas`, never `.values`, and styling goes through `range.format.*`:

```js
range.formulas = [["=D19*(1+$B$8)"]]
```

No separate recalculation step is needed there, because Excel calculates natively. For a standalone .xlsx file with no live Excel session, the skill tells Claude to build the workbook with Python/openpyxl and run `recalc.py` before delivery. Principles such as formula strings, cell comments, checkpoints and sensitivity loops apply identically in both environments.